Claude Haiku 5.5 is priced from $0.10 per million input tokens and $0.50 per million output tokens. It has a 1M-token context window and a 128K max output on the synchronous Messages API. The model supports adaptive thinking, in which it decides how much to think, and its default effort on the Claude API is `medium`. Its reliable knowledge cutoff is June 2026.